A machine learning lead is writing a proposal to have an automated grader check his agents' work. His director asks whether any measured gain has been reported and who measured it.

Anthropic published a figure for outcomes, the Claude Managed Agents feature in which developers define a rubric and a separate grader sends the agent back to revise until the result meets the bar. In its May 12, 2026 recap of Code w/ Claude SF, Anthropic wrote: "On our internal benchmarks, outcomes lifted task success by up to 10 points on the hardest problems." The proposal should keep three conditions attached to the number. It comes from Anthropic's internal benchmarks, "up to" makes 10 points the top of the reported gain, and it applies to the hardest problems rather than to tasks in general.